To confirm that the `~/.claude/CLAUDE.md` file written by your setup script was picked up in an Anthropic-hosted Claude Code cloud environment, look for the path `/root/.claude/CLAUDE.md`, which is how the file is listed in the session. It should be among the entries under **Memory files**. Do the check in the next cloud session you start after adding the script, and use the `/context` command to display that list.